Converting a Claude Enterprise spend figure to dollars takes two steps: read the string into a decimal type, then divide by 100. A decimal type is the better choice because binary floating-point should be avoided for large values. The division is needed because the Spend Limits API states every monetary value in the smaller unit of the organization's billing currency, cents in the case of USD. These units are called minor units.